On call one evening, Lena finds two long identifiers in a log line from the job that creates groups in her firm's Claude Enterprise tenant. The field labels were stripped, and she can't tell which string is the group and which is a role.

The prefixes help. The job calls Create RBAC Group in the Claude API, `POST /v1/organizations/rbac_groups`, a beta endpoint for Claude Enterprise organizations only (RBAC is role-based access control). In its example response, the group's `id` begins with `rbac_group_`, as in `rbac_group_012rppKaSVsmTo6NqRDXQXNF`. The `role_ids` field is an array of role IDs, and the entry in the example begins with `rbac_role_`: `rbac_role_016J8xVtKpDq3Wy9ZmN2hR4s`.

Going by that pattern, Lena reads the `rbac_group_` string as the group's identifier and the `rbac_role_` string as a role ID taken from the array.